To make a Claude Code plugin hook act only when its plugin is enabled, a bash script needs the value of the `enabled` key from the `.local.md` settings file. With the file's YAML frontmatter held in `$FRONTMATTER`, a short pipeline returns that value:

```bash
echo "$FRONTMATTER" | grep '^enabled:' | sed 's/enabled: *//'
```

After the result is assigned to `ENABLED`, the test `[[ "$ENABLED" == "true" ]]` guards the hook's logic, so any other value leaves it unrun. The plugin-dev toolkit's plugin-settings skill uses this approach in its hook example.